**Question:** When an app uses MCP tools with Claude, does Claude contact the MCP server itself? I'd like to know who does what from my question to the final reply.

**Answer:** In the example application from the Claude Academy course on Claude with Google Cloud's Vertex AI, Claude chooses the tool and the application's Model Context Protocol (MCP) client makes the call. Asking "What is the contents of the report.pdf document?" should go like this:

1. The application sends the list of available tools to Claude.
2. Claude decides to use the `read_doc_contents` tool.
3. The MCP client calls that tool on the MCP server.
4. The server returns the document contents.
5. Claude responds with the information.

Running the main application with this question serves as the end-to-end test once both client and server work.